**Green checkmark, empty toolbox**

After a failed call, a tutoring service's developer found her build of a lesson-planning plugin safely in the version list. Tutors still report that its skills don't work in claude.ai.

With the Plugins API on Claude Platform, storing files and registering the version's skills with claude.ai are separate steps. No field shows whether registration finished. The troubleshooting steps for the `registration_pending` error apply here, even if that code never appeared.

She first rules out the version's content scan and the plugin's installation settings. If the plugin is not pinned to a chosen served version, uploading the same files again reruns registration. It also stores another identical version, normally served at once, and members can then lose the plugin because of content scanning. If it is pinned, she uploads a new version and sets `served_version_id` to it.